**Q: My understanding is that the material contracts schedule isn't privileged once it has gone over as an exhibit to the signed purchase agreement. Does the claude-for-legal skill treat it that way?**

Yes. According to the `material-contract-schedule` skill in the corporate-legal plugin of anthropics/claude-for-legal, the disclosure schedule, once delivered as an exhibit to the executed purchase agreement, "is a deal document and is not privileged". The skill therefore says to strip any internal annotations before delivery. The timing matters, because the skill treats earlier versions differently: a pre-delivery working draft of the schedule is derived from privileged diligence materials and inherits their privilege and confidentiality status.